A bucket's KMS key and a workspace's customer-managed encryption key are two separate keys in Enterprise Frontier Safeguards (EFS, in beta) customer-owned storage on AWS. The first is the bucket's default encryption key, so it encrypts what Anthropic writes to the bucket. The second is attached to a Claude Platform workspace, and when it lives in AWS KMS, Anthropic calls it from account `915198916910`. If a workspace uses such a key and your resource control policy (RCP) statement denies AWS KMS actions, add that account to the statement's exception too.